Two engineers who studied together compare salaries and find a wide gap, and one of them takes the question to Darnell, her HR business partner. Darnell wants a structured way to explain why similar job titles can pay differently. The `/comp-analysis` skill in Anthropic's HR plugin names five key variables that affect compensation.

Role means function and specialization. Level covers IC (individual contributor) levels and management levels. Location refers to geographic pay adjustments. Company stage distinguishes startup, growth and public companies. Industry is illustrated by tech versus finance versus healthcare. Darnell can check the two jobs against each variable: a shared title may hide a different specialization, level, city, company stage or industry. When he runs `/comp-analysis`, those same five details describe the job he wants benchmarked.